**Is Claude Mythos 5.1 open to any developer who signs up, or is there a gate?**

There is a gate. Claude Mythos 5.1 is offered only to organizations that have been verified through one of Anthropic's verification programs, and the Cyber Verification Program is one example. An organization can request access in two ways: apply to the program that covers its use case, or contact its account team at Anthropic, AWS or Google Cloud.

Claude Mythos 5.1 is the restricted-access counterpart of Claude Fable 5.1. The two models offer the same capabilities and share specifications and pricing, so Claude Fable 5.1's 1M-token context window, 128K max output and base price of $10 input / $50 output per million tokens also describe Claude Mythos 5.1.